A startup check that confirms what the configured Claude model supports, before any user traffic reaches it, needs a programmatic way to get that information. Claude Platform provides one: code can query a model's capabilities and its limits directly, whether the model is `claude-sonnet-5-6` or another Claude model. The reference at https://platform.claude.com/docs/en/api/models/list describes how the lookup is done. The feature that answers these queries is the Models API, which Anthropic lists among the reference materials for Claude Sonnet 5.6.